**Coming from ML, I expect train/validation/test. Is a three-way split needed when hill-climbing a Claude app on an eval?**

Usually not. The default is two slices: train, whose transcripts the analyzer reads to propose changes, and test, which stays unread, is scored every round and picks the winning round. A third slice is optional and suits a large set, about 150+ cases, where you want a final number untouched by round selection. In that setup you carve out a *validation* slice, score it each round to pick the winner, and hold *test* back until the end. For most evals the extra bookkeeping isn't worth it.